**Claude Platform on AWS: opening the Verification Portal**

Claude Platform on AWS reaches Anthropic's Verification Portal through the Claude Console. Sign in to the Console from AWS with the **Admin** role, go to the Grants or Programs page at https://platform.claude.com/settings/grants, and click **Open Verification Portal**. The **Platform Zero Data Retention terms** are under **Programs** there. Accepting them too early can give zero data retention (ZDR) to end customers, meaning your own customers, who aren't eligible for it.